**Two people, two places: dividing MCP tunnel setup work**

Work on a new MCP tunnel in Claude Enterprise splits between a browser and a terminal. Everything inside claude.ai falls to a person holding the Owner or Primary Owner role. Everything in the terminal falls to an engineer working in bash or zsh. The engineer's tool depends on the target machine. For a Linux host, the answer is Docker Compose. For a Kubernetes cluster, the tunnel stack goes out through Helm, Argo CD, `kubectl apply` or Kustomize.